Several things that a Claude-made Home Screen widget involves draw on a plan's usage limits: creating the widget, changing it, every answer it receives from Claude, and Claude's safety checks of its actions. Each widget may also ask Claude only 30 times a day on each device, and past that it can display "Daily limit reached." These custom widgets in Claude for iOS are in beta on the Pro, Max, and Ultra plans.